**Limiting how deeply subagents nest in Claude Code**

Nesting happens when a subagent spawns a subagent of its own. Claude Code permits three layers under the main conversation by default, as of v2.1.219, and the third layer is the last. To forbid nesting, or to allow more layers, change `CLAUDE_CODE_MAX_SUBAGENT_SPAWN_DEPTH`, available since v2.1.217; `1` is the value that disables nesting. No setting gives unlimited depth, because every value other than a positive whole number in plain digits is ignored.

```json
{
  "env": {
    "CLAUDE_CODE_MAX_SUBAGENT_SPAWN_DEPTH": "5"
  }
}
```